**Decision guide: list your own agents, or let the workflow define them?**

In Claude Managed Agents (beta), a dynamic workflow run is a job that the session's agent plans as a workflow and spreads across threads. The server opens those threads as the workflow calls for them. Each one runs either an agent that you listed in `workflows.predefined_agents` or an agent that the workflow defines.

| | Listed agent | Workflow-defined agent |
|---|---|---|
| System prompt | Its own | Supplied by the workflow |
| Model | Its own | The session agent's model |
| Tools, MCP servers, skills | Its own | The session agent's |

**List an agent when a worker needs a configuration that you control.** A listed agent behaves like a roster agent, meaning one that a coordinator delegates to: it brings its own configuration. This is the choice when workers should use a different model from the session agent, or a system prompt that you wrote.

**Provide no list when the session agent's setup fits the workers.** The workflow then defines all of the agents that it runs. They inherit the session agent's `tools`, `mcp_servers` and skills, and permission policies on the tools stay in force. The inheritance is complete today, but the API makes no promise that it will stay complete.

**Check eligibility before listing.** An agent that has `multiagent` set, whichever of the two types it uses, can't appear in another agent's `workflows.predefined_agents`. The same restriction keeps it off another agent's roster. A coordinator that you built earlier therefore can't be reused as a worker while it has that block.